Max output for Claude Fable 5.1 is 128K tokens, a limit that applies to the synchronous Messages API. A higher ceiling exists for certain other models: the beta header `output-300k-2026-03-24` permits up to 300k output tokens on the Message Batches API. The supported models are Claude Opus 5.5, Claude Opus 5, Claude Opus 4.8, Claude Opus 4.7, Claude Opus 4.6, Claude Sonnet 5.5, Claude Sonnet 5, Claude Sonnet 4.6 and Claude Haiku 5.5. Claude Fable 5.1 is absent from that group.